**Can I predict the result of a memory conflict?**

*I'm writing integration tests for agents that share a `read_write` memory store on self-hosted Claude Managed Agents. What outcomes should my assertions expect when the store and the sandbox both move?*

Expect one of three, applied by the worker (the process on your host that syncs stores) at its next sync. Each case compares what happened on both sides since the previous sync:

| Store | Sandbox | After the sync |
| --- | --- | --- |
| Changed | Changed | File is overwritten by the store's version |
| Changed | Deleted | Store's version is written back to the sandbox |
| Deleted | Changed | Memory is created again from the file |

In the first two cases the agent's action is lost despite a successful tool call. These rules cover stores attached with `access: "read_write"`, and the feature is in beta.